**Per-model, per-location setup for CVP on Google Cloud**

On Google Cloud's Agent Platform, an organization using Claude under the Cyber Verification Program (CVP) turns on data sharing and advanced AI capabilities separately for every model and every location it uses. A team working in two locations, for instance, enables them in both. One step comes ahead of those settings: the organization has to accept a document called the Advanced AI Safety Addendum.